Feature dumps, over-explaining the obvious and code without context are three faults that a Claude Cookbooks author is told to avoid in the body of a notebook. The positive instruction is to give every feature or concept a core section of its own and to teach it by demonstrating rather than by documenting. This advice appears under "Core Cookbook Sections" in the style guide of the cookbook-audit skill in the anthropics/claude-cookbooks repository.